The RTMS SDK is the Zoom tool that the AI Companion Integration guide names for streaming a meeting's transcript live, while the meeting is still running. That guide belongs to the partner-built Zoom plugin for Claude in the GitHub repository anthropics/knowledge-work-plugins. It lists two prerequisites for RTMS: access approval from Zoom, and server infrastructure for WebSocket connections. Full RTMS documentation is kept in the plugin's `rtms` skill, to which the guide refers readers.